**Q: I'm new to this. People mention "the HIPAA configuration" when they talk about Claude Code and Cowork. What is it, exactly?**

It's an organization setting in Claude Enterprise. Applying it brings Claude Code (local mode) and Cowork (local mode) under your organization's Business Associate Agreement (BAA) with Anthropic. Local mode means sessions on a member's own computer: Claude Code in the terminal, Claude Code in the Code tab of Claude Desktop, or Cowork in Claude Desktop.

Treat it as an additional step. To cover Claude Enterprise features, the Primary Owner activates HIPAA compliance under "Data and privacy" and accepts the BAA. To cover Claude Code (local mode) and Cowork (local mode), the Primary Owner must also apply the HIPAA configuration to both products.